Finance at a warehouse-training content company wants Claude costs split into "ours" and "theirs". The developer searches for a query option that returns only customer-funded traffic and finds nothing.

No such option exists. The Usage and Cost Analytics API has neither a filter nor a field for who paid. Under Linked billing (Claude Platform OAuth, a Beta Service, in which requests can bill a customer's own Claude organization), you work it out from two fields on the cost endpoint. `amount` is your cost, and it's 0 for a request the customer pays for. `list_amount` is the list price in either case.

```python
def probably_customer_paid(amount, list_amount):
    return amount == 0 and list_amount > 0
```

When this Python check is true, the customer usually paid for everything in the row. Label the result as an inference in the finance report, since the pattern holds usually and not always.